It is launch morning for a travel agency's itinerary chatbot. The engineer sent harmless test prompts to a new Claude Platform workspace, the first to use the agency's bucket, and an object has just landed there. His manager asks whether customers can be switched over right now.

Enterprise Frontier Safeguards (EFS), in beta, calls for a wait first. Real traffic starts 10 minutes after the first new object appears under `slab/` or `safeguards-data/slab/` in the bucket selected under **Sealed Safety Data storage**. If the first object arrives at 9:04, customers move at 9:14 or later.

The wait matters because, until the bucket selection takes effect, Sealed Safety Data might go to Anthropic-managed storage, even from a new workspace. That data consists of prompts, responses and model reasoning, encrypted in Anthropic's format. During those 10 minutes he keeps to test requests with no sensitive data.